**How enterprises came to distribute plugins privately**

Sharing specialized Claude agents across a whole company became possible through private plugin marketplaces, one of five changes Anthropic grouped into a single release. The other four were simpler plugin building and customization, added admin control over marketplaces and connectors, new plugins and connectors covering more job functions, and Claude carrying tasks end-to-end between Excel and PowerPoint while passing context between the apps. These were the enterprise updates to Cowork and plugins that Anthropic announced on February 24, 2026.